`client.messages.stream()` is the Claude API TypeScript SDK method that starts a streaming request. It takes an object with `model`, `max_tokens` and `messages`, and it returns a stream that you read with a `for await` loop, one event per iteration.

```typescript
const stream = client.messages.stream({
  model: "claude-opus-5-6",
  max_tokens: 64000,
  messages: [{ role: "user", content: "Write a story" }],
});

for await (const event of stream) {
  // handle each event
}
```